An insurance agent has finished checking a month of commissions with Claude and wants the routine saved. He needs to verify that Claude understood it, without approving each step separately.

In Anthropic's Small Business plugin, the `build-agent` skill tells Claude to extract the task from the conversation and then confirm its shape in one pass rather than many. The skill's capture guide gives this example:

```
Here's what I think this is:

  1. Pull the carrier commission file from the monthly email
  2. Match each line against what's booked in the CRM
  3. Flag anything off by more than USD 5
  4. Draft a chase email per discrepancy, one per carrier
  5. You review and send

Rules I picked up: skip anything under USD 50. Anything over USD 500 you want to
look at yourself before it's chased.

Right?
```

The guide sums up the format as "One block, one question." The agent sees the numbered steps and the rules together and answers once.